**Q: Do I need to understand payment cryptography to follow the Claude Cookbook's fraud-review agent on Claude Managed Agents? It checks some kind of mandate first.**

You don't need to learn the protocol. The agent reviews agent-initiated payments, so before any behavioral analysis it verifies an AP2 (Agent Payments Protocol) mandate, the cryptographically signed credential that proves a user authorized the payment. The agent calls the `verify_mandates` tool and acts on its verdict, which covers three checks: valid, constraints-satisfied, and double-spend. The signing and verification details, which use ES256 JWTs, stay encapsulated in the Python module `ap2_mandates.py`. The signed mandates and receipts are stored in MongoDB alongside the transactions.